A bike-rental company's assistant hands some customers to staff when it could have helped them itself. The developer adds a line telling it to escalate only on request, replays the three conversations that annoyed her, and sees all three pass.

Replaying only the targeted cases hides collateral damage. In Anthropic's first tau2-bench retail search using the Claude API skill's `hillclimb` command, a similar edit on Claude Sonnet 5 at `low` effort told the agent to transfer to a human only when asked. It repaired the 3 cases it aimed at and broke 10 others, where the agent fell into a generic "say what you can and can't do" template. The score was 71.9%, so the search rejected and reverted it. Because `hillclimb` runs the full evaluation set for each proposed change, regressions like these show up; her edit needs that same complete run.